**Our admin made a rule in claude.ai that applies one Claude Tag Bundle in dozens of Slack channels. Since it's so broad, it ranks near the org level, right?**

Breadth doesn't lower its rank. A Bundle applied by such a rule counts at the first level, the channel level, exactly as if it had been attached to each channel directly. In an Anthropic-hosted environment, Agent Proxy therefore looks at it ahead of workspace Bundles.

The attachment that covers every workspace is a different thing: Slack defaults. Those come third, behind channel and workspace Bundles and ahead of wider ones such as organization Bundles. Agent Proxy stops at the first level with a matching domain entry (an allow or block rule) or Bundle credential. The Claude Tag API for managing entries is a Claude Enterprise beta.